**A tide-table builder declared next to the servers**

A sailing app's infrastructure lives in Terraform. Its newest piece is an agent that opens raw tide data, runs a calculation script and saves the tables, and so far someone has been creating it by hand from a laptop.

The Terraform provider can declare a Claude Managed Agents (beta) agent as an `anthropic_beta_agent` resource. To allow only the shell plus file reading and writing, set its `tools` argument as follows:

```hcl
tools = [
  {
    agent_toolset_20260401 = {
      default_config = { enabled = false }
      configs = [
        { bash = { enabled = true } },
        { read = { enabled = true } },
        { write = { enabled = true } },
      ]
    }
  },
]
```

`default_config` turns the whole built-in toolset off as a baseline, and each `configs` item overrides it for one tool. In HCL the tool name is the key of the item. `edit`, `glob`, `grep` and both web tools stay disabled.